Lena is designing a history screen in Go for the notes that a Bedrock agent setup keeps. Her mock-up has buttons to add, edit and remove entries in the history, copied from the screen for the notes themselves.

The Anthropic Go SDK exposes versions of memories (a memory being an entry in a Bedrock memory store) through the beta service `client.Beta.Bedrock.MemoryStores.MemoryVersions`. It has three methods:

- `Get` retrieves one memory version.
- `List` returns the memory versions of a store.
- `Redact` redacts one memory version.

`MemoryVersions` has no `New`, `Update` or `Delete` method, so Lena's add, edit and remove buttons have nothing to call there. Those three method names exist on the sibling service `client.Beta.Bedrock.MemoryStores.Memories`, where they act on memories. Her history screen can offer viewing, listing and redacting.